**How an MCP server advertises per-resource change notifications**

Some Model Context Protocol (MCP) servers can tell a client each time a particular resource changes, by delivering `notifications/resources/updated` on the stream that a `subscriptions/listen` request opens (protocol version 2026-07-28). A server that offers update notifications for single resources makes this known through its capabilities. The place is the `resources` capability, and the entry is `"subscribe": true`.